While writing a runbook for a media company's help desk, Samir asks a practical question: if Claude Code's policy check hits an error on someone's laptop, do that person's add-ons slip through or get stopped?

The add-ons are mods, plugins that run code inside Claude Code with the installing user's permissions and no sandbox. The check is the built-in guard, a policy mod that Claude Code loads ahead of every mod a user installs. The guard fails closed in two cases:

- If it can't read managed settings (the settings the organization deploys), it refuses every user's mod at load.
- If it can't check the deny rules for a tool call that a user's mod approved, it refuses the call.

Samir's runbook tells staff that a user whose mod was refused finds the reason in the debug log, which they read after starting a session with `claude --debug`.